The beta header `compact-2026-01-12` is required on Claude Messages API requests that use threshold compaction, which summarizes older context automatically at a token threshold. The Python SDK takes it through the `betas` argument of `client.beta.messages.create`:

```python
betas=["compact-2026-01-12"]
```

Its spelling differs from that of the edit type. The header separates its parts with hyphens, while the edit placed in `context_management.edits` is written `compact_20260112`, with one underscore and an unbroken date.